A librarian writing a Mac tool that suggests shelf-talker blurbs copied a few Swift files from GitHub into her project by hand to reach Claude. She would rather have a proper dependency.

Claude for Foundation Models, Anthropic's beta Swift package for Apple's Foundation Models framework, installs in three steps; for her tool it needs macOS 27 and Xcode 27, both betas. First she declares it in `Package.swift`:

```swift
dependencies: [
  .package(url: "https://github.com/anthropics/ClaudeForFoundationModels.git", from: "0.1.0")
]
```

In Xcode, the alternative is **File** > **Add Package Dependencies…** with the repository URL. Second, `ClaudeForFoundationModels` goes into the dependencies of the target that uses it. Third, her Swift file imports the package next to Apple's framework:

```swift
import FoundationModels
import ClaudeForFoundationModels
```

With those in place she can delete the copied files.